When an organization wants a connector to appear for every Claude Desktop on 3P user without anyone adding it, and wants it to stay in place because users can't remove it, the administrator deploys it to the devices. The connector can run remotely over HTTP or SSE, or locally over stdio. Either kind, deployed this way, is called a managed MCP server.